# Porting notes: EFS field names across the Claude SDKs

Code that onboards customers to Enterprise Frontier Safeguards (EFS) touches a few user profile fields whose spelling depends on the SDK language.

| Field | Default name | Variants |
| --- | --- | --- |
| EFS program entry | `programs.efs` | `Programs.Efs` in C# and Go |
| Approval state | `programs.efs.status` | `Programs.Efs.Status` in C# and Go |
| Access type | `access_type` | `accessType` in Java and PHP; `AccessType` in C# and Go |

**Why the code reads the first two.** The Claude Console shows **Pending** or **Rejected** for a marked customer and has no display for an approval. Confirming an approval therefore takes a `GET /v1/user_profiles/{id}` call. The Python version to port from is:

```python
client = anthropic.Anthropic()

profile = client.user_profiles.retrieve(profile_id)

print(profile.programs)
```

The ported code branches on the status, which takes one of three values: `pending`, `active` or `rejected`.

**The empty case.** The EFS entry can also be empty, meaning the customer has no EFS status at all. That situation calls for the troubleshooting steps for a customer with no status, so it needs its own branch. The value to test for is:

| Language | Empty value |
| --- | --- |
| General form | `null` |
| Python, Rust | `None` |
| Ruby | `nil` |
| Java | `Optional.empty()` |

**Why the code writes the third.** The Console has no way to set `access_type`. When the customer being onboarded buys API access from the platform, the user profile has to be created with the API, using whichever spelling of the field the SDK expects.